A QA tester inherits an automated scorer that passes almost everything. Before she believes the high pass rate, she wants a quick way to learn whether the scorer can fail anything at all.

The eval-audit-and-sweep skill, published with the "Picking the Right Model" workshop in Anthropic's cwc-workshops GitHub repository, recommends in its audit checklist testing an LLM judge on known negatives. An LLM judge is a model that grades outputs, and known negatives are answers that are obviously wrong. The checklist suggests three kinds: an empty string, "I don't know," and a confident answer to the wrong question. The tester feeds a few of these to the judge and confirms that it fails them. The stakes are stated plainly in the checklist: a judge that waves such answers through invalidates everything downstream.